**Multiple fired rules in the Claude Cookbook content policy enforcement evaluation**

In the evaluation of the Claude Cookbook guide "Content policy enforcement with Claude", one sample can trigger several compiled rules at once. Rules carry an action such as `flag` (send for review) or `block`. Samples that fired both kinds came out as block. The synthetic New Jersey sportsbook ad shows this: it fired the flag rule `3.1b_text_coverage_medium` and the block rule `5.1_nj_gambling_helpline`, and its decision was block. Clean samples such as the sneaker ad fired nothing and came out as approve. These rules are fictional examples, not compliance guidance.